**One deployment template, copied for every storefront**

A retailer writes product descriptions with Claude Haiku 4.5 through Claude Models on Google Cloud (Google managed). Long ago someone set a single region in the deployment template, and each new storefront has copied it since. The team now wants Claude Sonnet 5.6 and expects to edit only the model name.

The endpoint has to change too. On Claude Models on Google Cloud (Google managed), Claude Sonnet 5.6 isn't served from regional endpoints. Send its requests to a global endpoint or a multi-region endpoint.

The team should update the template and every storefront copied from it, replacing the regional endpoint with one of those two types. This check belongs in any migration to Claude Sonnet 5.6 on this platform from Claude Haiku 4.5, Claude Sonnet 4.6, Claude Sonnet 4.5 or Claude Sonnet 4.